Claude Fable 5.2 ran alone on Anthropic's internal agentic-coding benchmark of 370 repository tasks, with one attempt per task. At `low` effort it scored 88.9% and cost $1.05 USD per attempt. At `high`, which is its default effort on the Messages API, it scored 93.5% and cost $5.39 USD per attempt.